**Versions 0.26.0 and 0.27.0 of the Anthropic TypeScript SDK**

Version 0.26.0 of the Anthropic TypeScript SDK (anthropic-sdk-typescript), released on 2024-08-14, added prompt caching as a beta and added streaming helpers to the client. Version 0.27.0 followed one week later, on 2024-08-21, with a single listed feature: client support for browser usage. Prompt caching carried the beta label at the time of the 0.26.0 release.